Starting an outreach email with "I" is ruled out in favor of openers such as "You", "Your team", "Saw that" and "Noticed". The job of that first line is to acknowledge the specific signal observed about the prospect, for example recent heavy use of a product feature. The instruction appears in the email structure of the outreach formats guide used by the compose-outreach skill in the Common Room plugin, which is a partner-built plugin in Anthropic's knowledge-work-plugins GitHub repository.